Moving between current Claude Sonnet versions leaves the token limits unchanged, because all four Active versions share a 1M-token context window and a 128K-token output maximum. What changes is the alias used as the model ID in the Claude API. Claude Sonnet 4.6 is `claude-sonnet-4-6`, Claude Sonnet 5 is `claude-sonnet-5`, Claude Sonnet 5.5 is `claude-sonnet-5-5`, and Claude Sonnet 5.6 is `claude-sonnet-5-6`.